A controller at a crypto fund wants every on-chain transaction mapped to the right ledger account, and she expects a draft list of mappings right away. What she gets first is a round of questions.

That order comes from the `tres-erp-rule-suggestions` skill in the TRES Finance plugin for Claude Code. The skill guides users through creating ERP rules, which map transactions to accounting entries on the Tres Finance platform. Step 4, titled "Discuss with User (Architecture First)", tells Claude not to propose rules yet. Claude is to align with the user on architecture decisions in this order:

1. Inventory strategy
2. Income/expense strategy
3. Gain/loss and fees
4. Ignore rules
5. Missing coverage

The skill's principle is to align on each layer before proposing rules, so the controller sees a rule table only in Step 5, after the architecture is agreed.